# Worked example: capping output tokens for a staging workspace

An administrator wants a staging workspace on the Claude API to stay under 20000 output tokens per minute for one group of models. The tool for this is Set Workspace Rate Limits, `POST /v1/organizations/workspaces/{workspace_id}/rate_limits/{rate_limit_id}`, which sets or clears overrides for a single rate-limit group in a workspace. Covering a second group would take a second call.

The first decision is the limiter type. The choices are `requests_per_minute`, `tokens_per_minute`, `tokens_per_day`, `input_tokens_per_minute`, `input_tokens_per_minute_cache_aware`, `output_tokens_per_minute`, `tool_uses_per_second`, `fast_itpmca` and `fast_otpm`. The administrator selects `output_tokens_per_minute` and posts:

```json
{"limits": [{"type": "output_tokens_per_minute", "value": 20000}]}
```

The 200 response is the group's entry with the change applied, and the administrator goes through its fields:

- `type` reads `"workspace_rate_limit"`, and `workspace_id` and `rate_limit_id` identify the target.
- `group` has an `id`, a `display_name` and a `type` such as `"model_group"`.
- `models` is an array of strings.
- `limits` is an array whose items each have `type`, `value`, `org_limit` and `source`, where `source` looks like `{"type": "workspace"}`.

In the `limits` item for `output_tokens_per_minute`, the administrator confirms that `value` is 20000.

Some weeks later the cap is no longer wanted. The same endpoint removes it when the value is `null`, and the staging workspace falls back to the organization limit:

```json
{"limits": [{"type": "output_tokens_per_minute", "value": null}]}
```